**Drafting reviews before an admin has made the plugin available**

A manager whose admin controls plugins may not yet be able to add the one with a ready-made review skill. That does not block the work in Claude Cowork: an ordinary written prompt asking for evidence-linked reviews in the manager's framework does the task on its own. The plugin in question, Human Resources, supplies `/performance-review` as a convenient starting structure and can be left out.